A language tutoring app keeps one long conversation per student. On some turns it wants a quiz back from Claude, and on others a progress report, so the developer swaps the expected reply shape from turn to turn. She notices that the conversation's cached history stops being reused whenever the shape changes.

Two Claude API features interact here. JSON outputs, part of structured outputs, take the schema for Claude's response in `output_config.format`. Prompt caching is what the app relies on to reuse the earlier part of the thread. Changing `output_config.format` invalidates any prompt cache for that conversation thread, so each swap between the quiz schema and the report schema has that effect.

To avoid this cause of invalidation, she keeps `output_config.format` the same across the thread. One option is a single schema that lists the keys for both quizzes and reports. Where a change is unavoidable, she plans for the invalidation.